**prompts/canopy/BUILD_PLAN.md**

`prompts/canopy/BUILD_PLAN.md` is a project specification in Anthropic's GitHub repository anthropics/riv2025-long-horizon-coding-agent-demo. It describes Canopy, a JIRA-like project management application with issues, sprints, Kanban boards, epics, dashboards and filtering, and it sets out in detail both the core functionality and the aesthetic guidelines for the app. The repository was built for the AWS re:Invent 2025 demo. It is now archived and no longer maintained, and its code is provided as-is for reference.